The head of utilization review at a Medicaid managed care organization worries that an automated reviewer might turn members' requests away whenever paperwork is incomplete. He wants to know how the tool leans before his team changes any setting.

The Prior Authorization Review Skill in Anthropic's anthropics/healthcare repository ships with a default policy called Lenient Mode, set out in its `references/rubric.md` file. The stated goal is: "Request additional information instead of denying. Only approve when clearly supported." In practice, a problem with the provider, the billing codes or the clinical documentation produces a PENDING recommendation and a request for what is missing. The skill's README adds that in default mode the AI recommends APPROVE or PEND only and never recommends DENY. His organization stays fully responsible for every final authorization decision.